PR Steward, Anthropic's agent for open GitHub pull requests, responds to a person's review comment by attempting small, specific changes and replying to the comment. It doesn't always push a commit: when the request is large or concerns the design, PR Steward can reply without pushing. The agent is in public beta on Claude's Team and Enterprise plans.